A major version of the Anthropic Go SDK comes paired with a Claude API version: the one that was current when that major version was released. Every request to the Claude API uses an API version, and requests sent through the SDK use the paired one. Adopting a new API version therefore means upgrading the SDK to a new major version. Version 2.0.0, for example, is the first to use `2026-10-21`.